**Last-turn prefill: where support ends**

Last-turn prefill is the technique of placing your own text in the final assistant turn of a Claude API request, so that the start of the response is already written. Support for it ends with Claude 4.6 models and Claude Mythos Preview: starting with those models, a prefilled response on the last assistant turn is no longer supported. An application that depended on prefill with an earlier Claude model has to adopt an alternative approach as part of its migration.